**Preflight checklist: automating Claude Tag domain entries**

Work through these checks before you build a script that manages domain entries, the allow and block rules in a Claude Tag Bundle that govern Claude's network requests. The Claude Tag API is in beta (header `experimental-claude-tag-2026-10-21`) and is open only to Claude Enterprise organizations.

1. **Is your organization permitted to write entries?** Organizations with restricted changes can't add or update domain entries. One group in that category is organizations that store data outside the US. Confirm your status before designing around create or update calls.

2. **Can the API modify the target Bundle?** Certain Bundles can be edited only in claude.ai. The Bundle attached by an on-call setup is an example, so keep it out of your script's write targets.

3. **Will the traffic pass through Agent Proxy?** Agent Proxy is Claude Tag's network layer, and entries work only through it. If Claude runs in a self-hosted environment, its requests might bypass Agent Proxy, and your allow and block entries might not apply to them.

4. **Who can use the script's key?** Changes need an Enterprise Admin API key with the `write:claude_tag` scope. That key can broaden Claude's network access in two ways: by allowing hosts, and by deleting block entries regardless of who added them. Read-only entries are the ones it can't delete. Keep the number of people holding the key small. A job that only audits entries needs `read:claude_tag` instead.